**Q: Smallest possible Python script that asks Claude something through the Agent SDK?**

Use `query()`, the async function in the Claude Agent SDK for Python for querying Claude Code:

```python
import anyio
from claude_agent_sdk import query

async def main():
    async for message in query(prompt="What is 2 + 2?"):
        print(message)

anyio.run(main)
```

`query()` does not hand back a single string. It returns an `AsyncIterator` of response messages, which is why you consume it with `async for` and handle each message in the loop body. The loop lives inside an `async def main()` function, and `anyio.run(main)` starts that function. This version prints each message object as it is. The script needs Python 3.10 or later and the `claude-agent-sdk` package.